Reading a streamed tool call's input from its start block yields only `input: {}`. The real JSON has to be assembled from `input_json_delta` fragments and folded back into the block, and the result may be cut short when the stream ends early. This holds for three block types, `tool_use`, `server_tool_use` and `mcp_tool_use`, and the Anthropic SDK for C# lists it among the streaming pitfalls in its contributor guide, CLAUDE.md in anthropics/anthropic-sdk-csharp.